**API Structured Outputs versus Claude Agent SDK structured outputs**

API Structured Outputs is the way to use structured outputs directly with the Claude API, for single-turn requests without tool use. Structured outputs in the Claude Agent SDK serve agent workflows instead: the agent works through multi-turn tool use and returns JSON validated against your schema at the end. The tools used along the way can include custom tools that you give the agent to call during execution, before it returns the structured output.